A grocery wholesaler's developer wants a Claude agent that reviews stock levels on a timetable. His list of needs is short: see which runs have happened, stop the runs for a while during the warehouse's annual shutdown, and keep the setup in the repository under code review.

Managed Agents scheduled deployments fit this list. They have a run history, and they can be paused. Deployments are also among the resource types that `ant apply` (`ant` CLI version 1.30.0 or later) creates and updates from files. He describes the deployment in a file, previews the plan, and then applies it:

```bash
ant apply --dry-run .
ant apply .
```

He must commit `claude-lock.json`, the lockfile that records the ID of each created resource. In CI, if a run's lockfile never reaches the default branch, the next run creates the new resources again, scheduled deployments included.